As the only developer at a nonprofit, Kwame has nobody senior to look over his designs. He is about to restructure the donation database and would like a critical second opinion on the approach before any code changes.

A planning pattern from the Claude Code team at Anthropic uses two Claudes: one writes the plan, and a second is spun up to review it as a staff engineer, meaning a senior technical reviewer.

Kwame can apply it in Claude Code like this. He presses **Shift+Tab** to cycle into plan mode, where the plan is refined before implementation, and has the first Claude write the restructuring plan. He then spins up a second Claude, gives it the plan and asks it to review the plan as a staff engineer. After refining the plan with that feedback, he switches to auto-accept edits and Claude executes.